**Two different last-activity times for one conversation**

While testing, a developer at an architecture firm sees the list report one last-activity time for a Cowork conversation and a direct lookup report a later one. She wonders which to trust.

The direct lookup is exact. In the Compliance API, open to Claude Enterprise organizations, `updated_at` on the list of local sessions (conversations on users' machines) is a lower bound. It can briefly trail real activity when a session is still active at a page boundary or at the upper end of a `created_at` window. `GET /v1/compliance/apps/sessions/local/{session_id}` and its `/messages` endpoint always reflect the latest retained call.

For an integration that polls with overlapping `updated_at.gte` windows, this gives a second safeguard: periodically run a reconciliation pass over an older window. That is more thorough than making the overlap wider.